Dana's message with a recipe link failed to send, so she clicked **Retry**. Claude then asked permission to read the page, which it doesn't do for links she pastes in **Manual** mode.

In a Cowork task on your computer, Claude asks before fetching a link that is only in a message that failed to send and that you send again with Retry.

A second case can be just as surprising. When an app or a web address put the text in the message box, Claude asks about a link in that message, even if you edited the text before sending.

In either case, Dana reads the full address in the prompt and chooses **Allow once** or **Deny**. This applies to the latest version of Claude Desktop. Earlier versions and cloud tasks can differ, and organizations with their own model provider follow admin settings instead.